A contract might cap liability at 6 months of fees against a 12-month standard, or set a 60-day auto-renewal notice where the organization expects 90 days. It might make IP-infringement indemnification one-sided when the playbook calls for mutual coverage, or choose governing law in a jurisdiction that is acceptable without being preferred. These four cases are the illustrations of the YELLOW (Negotiate) rating in `/review-contract`, the contract review skill in the Legal plugin of Anthropic's knowledge-work-plugins repository.